**The "Use a different name on invoices" checkbox**

"Use a different name on invoices" is a box shown when adding or updating a payment method in Claude's Settings > Billing. For Pro, Max, and Ultra subscriptions purchased on the web, checking it lets invoices carry a name other than the one tied to the payment method. It does not alter invoices already paid, since those can't be edited.